Ethan is drafting a rollout note for a university department whose computers will get their Claude desktop settings from a server. He assumes that every value can be delivered without involving the people at the keyboards.

Some values do involve them. A bootstrap server is one way to configure Claude Desktop on 3P (19.9903.0 or later) for Claude Models on Google Cloud (Anthropic managed), the Anthropic-operated Claude API billed through Google Cloud; the others are the app itself, MDM and the Enterprise Admin Console. With a bootstrap server, five keys require user consent:

- project ID: `inferenceAnthropicGoogleCloudProjectId`
- workspace ID: `inferenceAnthropicGoogleCloudWorkspaceId`
- OAuth client ID: `inferenceVertexOAuthClientId`
- credentials file path: `inferenceVertexCredentialsFile`
- helper script path: `inferenceCredentialHelper`

The project and workspace IDs are needed for every authentication method, so Ethan's note mentions consent whichever method the department picks.